# Security Briefing: Hardware Buddy Devices

**Subject.** Hardware Buddy is the Bluetooth LE link between the Claude desktop apps and maker devices. It runs over the Nordic UART Service (NUS), the de-facto serial-over-BLE standard. Anthropic's protocol reference in the claude-desktop-buddy repository points out two risks, and both are handled in the device's firmware.

**Risk one: eavesdropping.** The desktop app does not insist on encryption. It supports encrypted and unencrypted devices alike, and it connects whether or not the device asks for an encrypted link. What crosses that link includes transcript snippets and tool-call hints. If the device is unencrypted, anyone in radio range with a cheap nRF dongle can sniff that traffic.

**Recommended response.** The reference says that a device should require LE Secure Connections bonding. Doing so takes two settings. The NUS characteristics are marked as encrypted-only, along with the CCCD (client characteristic configuration descriptor) of the TX characteristic, which carries device-to-desktop notifications. The device also advertises DisplayOnly IO capability.

**Risk two: overwritten files.** This one concerns only devices that accept folder push, the transfer that begins when a user drops a folder on the Hardware Buddy window. Each file is announced with a path:

```json
{"cmd":"file","path":"manifest.json","size":412}
```

The desktop passes along whatever filenames are in the dropped folder.

**Recommended response.** Firmware should validate `file.path` before it writes anything, rejecting `..` and absolute paths. The stated exception is a device whose filesystem holds nothing that the maker would mind having overwritten.